`terminated` is the status of an archived thread in Claude Managed Agents (beta), and every thread of a dynamic workflow run reaches it no later than the end of its run. The server does the archiving and may act earlier, as soon as the thread returns its result or the run finishes with it. If the thread is still running or waiting on the client at that point, the server stops it first, and any call from that thread still waiting on the client is void.